A Claude Code cloud session runs in a cloud VM, so several things you use locally are out of its reach:

- MCP servers added at local or user scope, which are saved in `~/.claude.json` on your machine.
- An interactive sign-in such as AWS SSO, whose browser-based login can't run in a cloud session.
- Services the VM isn't allowed to call, because network access is limited by default.

For a gap in code or configuration, push your commits and commit your own configuration to the repo.